# Design note: what the MCP Inspector web client keeps and what it drops

The MCP Inspector's web client does not store everything you type or fetch in one place. Knowing where each item goes tells you what to expect after a restart.

**Install-level settings.** The **Client settings** dialog, reached from the header, applies to every server, so its contents are saved once, in `client.json`. The enterprise identity provider's client secret is the item routed elsewhere: it is placed in the secret store.

**The webhook address.** **Webhook receiver (Events)**, in the same dialog, holds the public address of the Inspector's webhook receiver. It is not written anywhere and is gone when the process ends.

**Imported servers.** Since version 2.21.0 a server can be imported from its Server Card, the static `application/mcp-server-card+json` document (SEP-2127, `io.modelcontextprotocol/server-card`) that describes a remote MCP server before any protocol exchange. The import produces an ordinary Streamable HTTP or SSE entry with a URL and headers. The catalog, which is the file holding the server list, gains one card-specific item: the `serverCard` field, recording where the card came from so that it can be found again.

**The card.** Its contents are never stored. A card is also only advisory: whenever it and the live connection disagree, the value from the live connection is the one that counts.

| Item | Kept in |
| - | - |
| Client settings | `client.json` |
| IdP client secret | Secret store |
| Webhook receiver address | Nowhere; lasts for the process |
| Imported URL and headers | Catalog entry |
| Card's source | `serverCard` field |
| Card JSON | Not stored |